**What running a fleet would take**

Operating several sandbox hosts together needs a shared store for four things: the ledger, the stops, the evidence of use and the starting grants. Kept as local files, they diverge between machines, so stopping a session on host A has no effect on host B, and a shrink (removal of unused network rules) on A would take out a rule used only on B. No such store exists in the openshell-policy reference of anthropics/claude-quickstarts, which works on one host. A related constraint applies there: `state/` is written by the dispatcher, the reviewer, the collector, `stop` and `resume`, so one account runs them all.